Calls to the Claude Tag API, a beta for Claude Enterprise organizations, need an Enterprise Admin API key that belongs to the whole organization, and the primary owner is the person to request one from. When the credential sent is of another kind, the API answers with status `403`, says that it takes a scoped key bound at the organization level, and sets the error code to `organization_level_scoped_api_key_required`.